A validation layer in a library-catalog assistant rejects any stream event whose type lacks a dot. The rule worked for months against Claude Managed Agents, until the team enabled live reply text and the logs filled with "malformed type" warnings.

The rule mirrors a real pattern. Persisted events are named `{domain}.{action}`, as in `agent.message` or `session.status_running`. Event deltas, the beta preview feature (header `managed-agents-2026-04-01`), add two types that are the exception to that convention: `event_start` and `event_delta`.

Matching those two strings exactly, before any dot check, clears the warnings. In Python:

```python
for event in stream:
    match event.type:
        case "event_start":
            print(event.event.type, event.event.id)
        case "event_delta":
            print(event.event_id)
        case _:
            print(event.type)
```

The nested `event.type` inside an `event_start` does hold a dotted name, because it names the upcoming event, either `agent.message` or `agent.thinking`.